**How do I word the "it's fine to be unsure" instruction for Claude? An example would help.**

Hand Claude an exact sentence to fall back on, and name the conditions for using it. This prompt does that for a merger and acquisition analysis, with `{{REPORT}}` standing in for the report text:

```text
As our M&A advisor, analyze this report on the potential acquisition of AcmeCo by ExampleCorp.

<report>
{{REPORT}}
</report>

Focus on financial projections, integration risks, and regulatory hurdles. If you're unsure about any aspect or if the report lacks necessary information, say "I don't have enough information to confidently assess this."
```

Two triggers appear in the final instruction: Claude being unsure, and the report missing needed information. Permission of this kind can drastically reduce false information, although it doesn't eliminate hallucinations (incorrect or context-inconsistent text) completely.